**Q: My hook callback in the Claude Agent SDK for TypeScript crashed on a bug. Can I make a broken hook stop the action?**

Yes, with version 0.3.317 or later. That release added `onFailure` to hook matchers, the entries that hold your hook callbacks. When `onFailure` is `"block"`, a hook that throws or returns invalid output blocks the action. A matcher with the setting looks like this, where `myHook` is your own callback:

```ts
const matcher = { hooks: [myHook], onFailure: "block" };
```

Version 0.3.317 also added a warning message in the stream when a hook callback fails, so your app can notice the failure. Keep `hooks` an array: version 0.3.327 began refusing a Set, generator, plain object, `true` or number there.